**Writing a thin HTTP wrapper by hand. Base path for memory stores, plus the create, archive and list-memories routes?**

Claude Managed Agents memory stores sit under `/v1/memory_stores`. The three routes are:

```
POST   /v1/memory_stores
POST   /v1/memory_stores/{memory_store_id}/archive
GET    /v1/memory_stores/{memory_store_id}/memories
```

The first creates a store, the second archives one, and the third lists the memories (the individual text files) inside it. `{memory_store_id}` is the store's `memstore_...` ID.

The feature is in public beta under the `agent-memory-2026-07-22` beta header, which your wrapper has to send itself. Adding `managed-agents-2026-04-01` to the same memory store request returns a 400. Treat the archive route with care: there is no unarchive, and an archived store can't be attached to new sessions and rejects new memory writes.